# How to check a skill entry in an MCP host

These steps apply to a host that receives Agent Skills entries from `skills/list` under the MCP Skills Extension (SEP-2640, created 2026-04-23, Final status). An entry has three fields: `uri`, `frontmatter` and `resources`.

1. **Look at the type of `resources`.** An array or the string `"dynamic"` is valid. For a missing field or any other value, do not load the skill.

2. **Decide on dynamic skills.** A server MUST send `"dynamic"` when generated content prevents stable digests, so the marker signals intent and is not an error. Such a skill has no content integrity and cannot be content-bound. Your host MAY decline it.

3. **Inspect an array.** It has to be complete, with no file repeated. Confirm that one item matches the entry's top-level `uri`, since that item holds the digest and size of `SKILL.md`, and that every other item lies within the skill's directory.

4. **Compare name and path.** The final skill-path segment of `uri` MUST equal `frontmatter.name`. For `skill://pdf-processing/SKILL.md` the name is `pdf-processing`. The `frontmatter` object also MUST be identical in content to the frontmatter in the actual `SKILL.md`.

5. **Tolerate reserved keys.** Inside the frontmatter `metadata` object, the prefix `io.modelcontextprotocol/` is set aside for metadata that MCP extensions define. SEP-2640 defines none, and implementations SHOULD ignore the ones they do not recognize.

6. **Budget with `size`.** Every array item carries the byte length of the raw content behind its digest, which lets you apply limits before any fetch. When a file is later read, a length that differs from `size` is a verification failure equal to a digest mismatch, whether or not you go on to compute the hash.